**Live preview text cut off halfway. Is my accumulator broken?**

*I render Claude Managed Agents replies as they stream, using event deltas. Occasionally the preview stops mid-sentence, yet the final message is fine. Bug on my side?*

Probably not. Event deltas, the beta Managed Agents feature that streams response text while the model is generating it, are best effort. When the server is under load it might shed deltas for an event. In that case you get an unbroken prefix of the text, with no holes in the middle, and then nothing more for that event. The buffered `agent.message`, emitted after the model request completes, still arrives with the whole text. Replace your preview with that event when it shows up, and never treat the text you accumulated from deltas as the final response.